**For debugging, I was going to dump Claude's compaction summaries to our logs and maybe show them in the chat UI. It's just a recap, so that's harmless, isn't it?**

Skip both. The summary inside a Claude API compaction block can hold secrets, so an application should neither display it nor write it to logs. This applies to the compaction beta (`compact-2026-01-12`), where the Go SDK type is `anthropic.BetaCompactionBlock`. For debugging, record only that a block appeared:

```go
for _, block := range resp.Content {
    if _, ok := block.AsAny().(anthropic.BetaCompactionBlock); ok {
        fmt.Println("compaction block")
    }
}
```

You still append the response to the conversation history with `params.Messages = append(params.Messages, resp.ToParam())`, which needs no printing of the summary.